After a data analyst shares her Cowork plugin with a colleague, she notices that its server settings point to a folder on her own laptop and contain her key typed in directly. The create-cowork-plugin skill in Anthropic's knowledge-work-plugins repository addresses both: all MCP configs support `${VAR_NAME}` substitution. `${CLAUDE_PLUGIN_ROOT}` expands to the plugin directory, and the skill says to always use it for portability. Any other name, written generically as `${ANY_ENV_VAR}`, pulls in a user environment variable.

```json
{
  "mcpServers": {
    "my-server": {
      "command": "node",
      "args": ["${CLAUDE_PLUGIN_ROOT}/servers/server.js"],
      "env": {
        "API_KEY": "${API_KEY}"
      }
    }
  }
}
```

With this version of `.mcp.json`, the path follows the plugin and the key comes from her colleague's environment. The skill also says to document all required environment variables in the plugin README, so she lists `API_KEY` there.